A tester at a freight brokerage, Kwame, wants an automated run to move down a long list of shipments on screen. His first idea is to send the Page Down key repeatedly.

The computer toolset in the Claude API beta Messages reference has a dedicated tool for this, `scroll`, with input type `BetaComputerScrollInput`. Its description includes a direct warning: "Do NOT use PageUp/PageDown to scroll." The tool scrolls the screen at the specified (x, y) pixel coordinate, or at the current cursor position if `coordinate` is omitted. `scroll_amount` counts clicks of the scroll wheel, and `scroll_direction` is "up", "down", "left" or "right".

An input that scrolls down five clicks over the shipment list looks like this:

```json
{
  "scroll_amount": 5,
  "scroll_direction": "down",
  "coordinate": [640, 400]
}
```

Leaving out `coordinate` would scroll wherever the cursor currently sits.